For a tabletop role-playing companion, the designer sketched three on-screen elements: a pulsing candle while the narrator deliberates, a scroll for the story text, and a note when the long campaign history gets condensed. The prototype tries to fill the scroll from the deliberation events and displays nothing.

Each element maps to its own Claude Managed Agents event. `agent.thinking` suits the candle: it is a progress signal that the agent is thinking, and it does not carry the thinking content, so there is no text in it to render or save. The scroll should be filled from `agent.message`, which holds the agent's text output. By default that event is buffered and is emitted only after the model request that produced it finishes, which makes the candle useful in the meantime. Finally, `agent.thread_context_compacted` reports that the conversation context was compacted and can trigger the note.